Waiting for a Claude Message Batches API job in Java means checking, sleeping and checking again. A 60-second pause is one example interval. After the batch reaches `MessageBatch.ProcessingStatus.ENDED`, the count of successful requests comes from `batch.requestCounts().succeeded()`.

```java
while (!batch.processingStatus().equals(MessageBatch.ProcessingStatus.ENDED)) {
    Thread.sleep(60_000);
    batch = client.messages().batches().retrieve(batch.id());
}
System.out.println(batch.requestCounts().succeeded());
```

Reassigning `batch` on every pass is what brings in the new status, and the Anthropic Java SDK method that supplies it is `retrieve`.